**Showing who sent a message and what it said**

A front-end developer at a logistics company wrote his own parser to cut the tags out of messages that other agents send to his TypeScript Agent SDK app. The parser is mostly unnecessary. A message from a teammate, subagent or other Claude Code session is a peer message, and its `peer` origin has two fields to render. `name` is the sender's display name, and `body` is the text between the `<cross-session-message>` or `<agent-message>` tags in `message.content`. Both fields require Claude Code v2.1.205 or later.

The `body` field can be absent. In that case, he renders the message text as plain text, keeping its tags and any notes. Before Claude Code v2.1.299, that plain-text rendering applies to every peer message. The messages reach his stream once `extraArgs` is set to `{ "replay-user-messages": null }`.